**Worked example: a valid response from an MCP weather tool**

This example follows Model Context Protocol (MCP) specification version 2026-07-28. A server offers a tool named `get_weather_data`, and its definition includes an `outputSchema`, an optional JSON Schema that describes the tool's structured result:

```json
"outputSchema": {
  "type": "object",
  "properties": {
    "temperature": { "type": "number", "description": "Temperature in celsius" },
    "conditions": { "type": "string", "description": "Weather conditions description" },
    "humidity": { "type": "number", "description": "Humidity percentage" }
  },
  "required": ["temperature", "conditions", "humidity"]
}
```

Declaring this schema places an obligation on each side. The server MUST return structured results that conform to it, and the client SHOULD validate what it receives against it.

Suppose the reading is 22.5 degrees, partly cloudy, with 65 percent humidity. The server first builds an object with all three required keys and puts it in `structuredContent`. It then serializes the same object to a string and returns it in the `content` field as a text item, whose form is `{"type": "text", "text": "..."}`. That second step exists for backwards compatibility: a tool that returns structured content SHOULD also supply the serialized JSON in a TextContent block.

```json
{
  "jsonrpc": "2.0",
  "id": 5,
  "result": {
    "resultType": "complete",
    "content": [
      {
        "type": "text",
        "text": "{\"temperature\": 22.5, \"conditions\": \"Partly cloudy\", \"humidity\": 65}"
      }
    ],
    "structuredContent": {
      "temperature": 22.5,
      "conditions": "Partly cloudy",
      "humidity": 65
    }
  }
}
```

The quotation marks inside `text` are escaped because that value is a string, whereas `structuredContent` holds the object itself. Omitting `humidity` from `structuredContent` would break the schema's `required` list and therefore the server's MUST.